A site reliability engineer named Viktor has confirmed that his team's hosted MCP server, which gives Claude Code extra tools over HTTP, is up and answering. Claude Code still reports a timeout at startup. He has already lengthened the wait with the `MCP_TIMEOUT` environment variable, which sets the startup limit in milliseconds:

```bash
MCP_TIMEOUT=120000 claude
```

Nothing changed, and he is tempted to try an even bigger number.

His Claude Code version is the thing to look at. Before v2.1.299, some connections to HTTP MCP servers that were up timed out at startup regardless of the `MCP_TIMEOUT` value. If Viktor is running one of those versions and a working HTTP server still times out after the limit has been raised, he should update Claude Code.